**`refresh_token`: when it is issued and how it is used**

`refresh_token` appears in the token response for signing in with Claude (a Beta Service) only if the sign-in included `offline_access`. Beside it comes `refresh_token_expires_in`, the seconds left until it expires, which is omitted when no refresh token exists. To get a current ID token, for example to check that the person's access hasn't ended, the app sends a token request containing its `refresh_token`, with `grant_type` set to `refresh_token`. The resulting ID token has fewer claims than one from a sign-in.